Mei shares a Python notebook with her analytics team. It drives Claude through the Agent SDK, and she does not want each colleague's personal Claude Code configuration, or the settings stored with the project, to be picked up when they run it. So far she has been asking people to move their settings aside by hand.

`ClaudeAgentOptions` in the Python Agent SDK has an option for this. Passing an empty list as `setting_sources` makes the run self-contained: neither user nor project Claude Code settings are loaded. She then states what the run needs directly in the options:

```python
options = ClaudeAgentOptions(
    cwd=str(WORKSPACE),
    model=MODEL,
    allowed_tools=["Read", "Write", "Edit", "Glob", "Grep", "Workflow"],
    permission_mode="acceptEdits",
    setting_sources=[],
)
```

Here `WORKSPACE` is the folder the agent works in, and `MODEL` names the session's model.